# Decision guide: choosing a kit mode for a Binder Gauntlet run

Binder Gauntlet is Anthropic's Claude Code skill for designing and checking de novo miniprotein binders. Its tools can come from Anthropic's `uplifting-biomolecular-modeling` release of accelerated builds, where each kit runs its tool in a named mode.

| If you need | Mode |
|---|---|
| The unmodified tool | `off` |
| The same outputs, faster | `exact` |
| More speed still, accepting small documented numeric differences | `fast` |
| The least GPU memory, for inputs the other modes cannot hold | `big` |

Check two things before relying on the table. Not every kit offers all four modes, and most kits run `fast` when no mode is named.

**Keep the mode constant.** The Binder Gauntlet guide says to use the same mode for the controls (known binders and non-binders of the target, run through the same screen) and for the candidate designs. If Boltz-2 scores the candidates in `exact`, it scores the controls in `exact` too.

**Decide which predictors do what.** Screening needs at least two of AlphaFold2-multimer (ColabFold), Boltz-2, Chai-1, ESMFold2 and Protenix. In this workflow Claude uses two during design, and the guide's ideal is to reserve one or two others for the final check.

**Write the choice down.** The mode is recorded in `TOOLS.md`, a one-page file made from the skill's `TOOLS.md.example`. That file also gives the place where GPU work runs, the way to call each tool, the location of the weights and each tool's GPU memory need. The workflow starts with Claude reading `TOOLS.md`, and every tool call is written from it.